A flashcard generator turns lecture notes into cards with fixed fields, and its importer breaks whenever a field is missing. The developer retries until the output parses. The company's account is a CMEK organization, and the team is choosing among Claude models.

Structured outputs fit the response format, and strict tool use fits the inputs that Claude passes to tools. Both are generally available (GA) on the Claude API, Claude Platform on AWS, Amazon Bedrock, Google Cloud Vertex AI and Microsoft Foundry, so the choice of platform does not block them.

The combination of organization and model does. In a CMEK organization, structured outputs and strict tool use are not available for Claude Fable or Claude Mythos models. This team therefore picks a model outside those two families for card generation, or keeps its own validation if it stays on a Claude Fable or Claude Mythos model.